Antibody-loop interfaces turned out to be a patchy blind spot for a structure-prediction screen against PD-L1. The variable regions (Fvs) of avelumab and BMS-936559 were recognised, while those of atezolizumab and durvalumab, constructed in the same manner from entries of the same period, were not, and the single-domain antibody KN035 was missed too. No sequence-level feature in the test accounted for which Fvs were recognised. The misses say something about the screen and nothing new about the antibodies, according to the Binder Gauntlet back-tests in Anthropic's life-sciences repository.